One fixed set of default headers does not suit a custom HTTP client that uses an organization-scoped key for both the Claude API and the Admin API. With a key scoped to the whole organization, Claude API requests must include a workspace ID, a value starting with `wrkspc_`. The Admin API goes the other way and refuses the header that carries that ID. The client therefore decides per request type, including `anthropic-workspace-id` on a Messages call and dropping it from an Admin API request.